A market research assistant runs a long web crawl. When the crawl ends, the developer's code pastes the findings into the `system` prompt of the next request, since that seemed the easiest way to deliver late data.

Async tools on the Claude Messages API give late data a proper place. The application answers the crawl call with a `tool_result` whose `status` is `"running"` and later sends another `tool_result` for the same call with the findings. Tool output belongs inside `tool_result` blocks, and it should stay out of `system` prompts and plain `text` blocks in user messages. All of it counts as untrusted: the first result, the late result, and the output of every other tool that Claude calls while the crawl is running. This practice lowers the risk of prompt injection, in which planted text tries to redirect Claude, but doesn't remove it.